Someone on a translation agency's team pasted a resource ID from a chat message into a config file, and the glossary tool that reads it now gets this body back from the Claude API:

```json
{
  "type": "error",
  "error": {
    "type": "not_found_error",
    "message": "The requested resource could not be found."
  },
  "request_id": "req_011CSHoEeqs5C35K2UUqR7Fy"
}
```

This is HTTP 404 `not_found_error`, which the Claude API returns when the requested resource was not found. Two parts of the request URL deserve inspection: the endpoint path, and any resource IDs placed in it.

The developer should print the full URL that the tool sent and compare it character by character with the intended path and the original ID. A pasted ID that lost its last character would explain the error. Status 404 is not among those the SDK retries by default, so the URL must be corrected first.